Getting PingOne to send Claude the same address at provisioning and at login means pointing both paths at a single attribute. In the Claude app's Attribute Mappings, reached through Connections → Applications, the SAML/OIDC email attribute or claim and the SCIM field `emails[primary].value` should each draw from Email Address. Save the change and follow it with a full re-sync so existing seats pick up the new value. This resolves the SSO/SCIM email mismatch for Enterprise and Console organizations that provision through SCIM.